**Q: I've been doing this job a long time, and my cases differ a lot. My guess is that `/matter-intake` uses identical questions for all of them so that they can be compared side by side. Have I got that right?**

You have. The `/matter-intake` skill in the claude-for-legal litigation-legal plugin puts every new matter through the same intake so that the portfolio stays comparable. Each of its three outputs has its own job. Uniform rows in `_log.yaml`, the portfolio log, are what let the status skill roll matters up. The narrative in `matter.md` captures what a row can't hold. The `history.md` file that the intake seeds becomes the matter's event record.